**Worked example: a morning of supplier paperwork with the PaperOffice plugin**

An accounts clerk has connected the company's PaperOffice account to Claude through the PaperOffice plugin from the Claude marketplace. The invoices, contracts and delivery notes are already in PaperOffice, some as scans and some as phone photos. She uploads none of them into the chat, since the plugin has Claude work on documents where they are stored. The three requests below are among those PaperOffice suggests trying.

*Request 1: "Which supplier invoices are due this month?"* The tool names in the plugin's listing all start with `po_`, and two of the analytics tools refer to deadlines: `po_analytics_due_dates_get` and `po_analytics_financial_overdue_get`.

*Request 2: "Find our lease agreement and tell me the last day for notice."* The clerk does not remember the file name. PaperOffice says the plugin finds documents by what they say, using full text, OCR (optical character recognition), meaning and entities, and that scans are included. A scanned lease is therefore within reach of the search. The listing also shows a tool named `po_aiocr_analyze`.

*Request 3: "Check this delivery note against the order."* For a comparison like this, the plugin lets Claude read a document's text as well as its extracted fields. Each value comes with its place in the original document, so a figure can be traced back to the spot it was read from.

PaperOffice's list of suggestions has two more entries: "Start our approval workflow for the new invoices." and "Redact the personal data in these HR files before I share them."